**Opus 5 used to reject all my Claude Code requests at xhigh effort with thinking disabled. Is that still the case?**

That was the behavior before v2.1.251. Claude Code then sent requests at whatever effort level you set, so Opus 5 rejected every request above `high` while extended thinking was off. Claude Code now sends effort `high` instead to models it knows reject that combination, such as Opus 5, which means the request doesn't run at `xhigh`.

The wording changed earlier. Before v2.1.242, Claude Code displayed the API's own message:

```text
API Error: 400 output_config.effort 'xhigh' is not supported when thinking is disabled on this model. Use effort 'high' or below, or enable thinking.
```

Later versions phrase it as `Effort 'xhigh' isn't available with thinking turned off on this model`.